Sonnet 4.5 (full ID `claude-sonnet-4-5-20250929`) has a retirement date of November 30, 2026 and is retired on Anthropic-operated platforms. That date applies to the Claude API, Claude Platform on AWS, Claude Models on Google Cloud (Anthropic managed) and Microsoft Foundry. Amazon Bedrock's `bedrock-runtime` is an exception that still serves Claude Sonnet 4.5. For a user who asks for "sonnet 4.5", the suggested model is Claude Sonnet 5.6, which has the ID `claude-sonnet-5-6`.